# Worked example: tracing a denial through Claude Code hook scripts

Several scripts in the advanced reference (`references/advanced.md`) of the plugin-dev plugin's hook-development skill (`anthropics/claude-plugins-official`) refuse an operation in the same way: they write a JSON decision to stderr and exit with code 2. The secret detection hook shows the steps.

```bash
input=$(cat)
content=$(echo "$input" | jq -r '.tool_input.content')

if echo "$content" | grep -qE "(api[_-]?key|password|secret|token).{0,20}['\"]?[A-Za-z0-9]{20,}"; then
  echo '{"decision": "deny", "reason": "Potential secret detected in content"}' >&2
  exit 2
fi

exit 0
```

Take content in which the word `token` is followed within a few characters by an unbroken run of 24 letters and digits. The keyword matches, the run meets the minimum of 20 alphanumeric characters, and the script exits 2. Content without such a sequence reaches `exit 0`.

Two other examples deny on different grounds. The rate limiter keeps the current minute (`date +%Y%m%d%H%M`) and a count in `/tmp/hook-rate-$$`. A new minute resets the count to 1, and a count greater than 10 within the same minute yields `{"decision": "deny", "reason": "Rate limit exceeded"}` and exit 2. The Slack script extracts `.tool_name` with `jq -r`, posts a JSON `text` message that the hook blocked that tool's operation using `curl -X POST "$SLACK_WEBHOOK"`, then writes `{"decision": "deny"}` to stderr and exits 2.

The reference's unit tests rely on these exit codes. Its `test-hook.sh` pipes sample JSON into `validate-bash.sh` and checks `$?`, expecting 0 for `{"tool_input": {"command": "ls"}}` and 2 for the command `rm -rf /`.